Deciding whether lower effort or a cheaper model is safe for a Claude API workload does not require a large test suite. Roughly 20-30 real requests, fixed once and reused unchanged, suffice for per-lever decisions. One script invocation handles one configuration: it saves the outputs and `response.usage`, then prints pass rate and cost per task. Repeating the invocation across configurations produces a sweep. Multiplying the number of inputs by the number of configurations and the baseline cost per task gives the spend to approve beforehand. Together these parts form the minimal eval recipe.